The word "approved" went out on the team chat at a lighting design studio, and a developer booked an afternoon to accept Anthropic's terms. The studio had applied from a link sent by the vendor of its Claude-based spec-sheet tool. When she opened the page, the button she expected wasn't there.

Approval for Enterprise Frontier Safeguards (EFS, in beta) appears three ways in Anthropic's Verification Portal:

- **Approved**, with **Finish setup**: the company proceeds to setup.
- **You're approved**, with **Set up organizations**: the EFS terms aren't open to the company. For EFS, click **Contact support**. The data retention exemption is still available where Legacy ZDR (legacy zero data retention) applies.
- **Setup isn't open for this organization yet**: the company is approved, but this organization can't accept the terms. Click **Contact support**.

Only the first lets her go ahead that afternoon.